The computer use tool, browser use tool, Skills API, and Files API were all available on the Claude Platform when Anthropic announced general availability. Availability elsewhere differed by feature. The Skills API and the Files API were also offered through Microsoft Foundry. For the updated computer use and browser use tools, Anthropic said they were coming soon to Google Cloud's Vertex AI.